Python and TypeScript have methods that return a turn's tool results, but the Ruby SDK's beta tool runner for the Claude API has no such hook. Ruby code finds the results in the history. Once a call to `runner.next_message` completes, that turn's tools have already run and their output sits in the final message, which Claude will not receive until the next request. The place to inspect it is `runner.params[:messages].last`, with `runner` created by `client.beta.messages.tool_runner`.

```ruby
message = runner.next_message
puts runner.params[:messages].last
puts message.content
```